**Q: First time using the MCP connector in the Claude Messages API. What belongs under `mcp_servers`, and what belongs under `tools`?**

Think of it as where versus which. In the current beta format, an `mcp_servers` entry says how to reach the remote Model Context Protocol server: `"type": "url"`, `url`, `name` and `authorization_token`. It carries no `tool_configuration`; that field belongs to the deprecated `mcp-client-2025-04-04` version. Settings for the server's tools go in `tools`, as an MCPToolset object with `"type": "mcp_toolset"`. Its `mcp_server_name` has to match the server's `name`, which is how the two are linked.

```json
{
  "mcp_servers": [
    {
      "type": "url",
      "url": "https://mcp.example.com/sse",
      "name": "example-mcp",
      "authorization_token": "YOUR_TOKEN"
    }
  ],
  "tools": [
    {
      "type": "mcp_toolset",
      "mcp_server_name": "example-mcp"
    }
  ]
}
```